Something still gets flagged under Zero Data Retention with a customer-owned bucket, because Anthropic's automated safety monitoring keeps operating there. On the Enterprise Frontier Safeguards (EFS) beta, for eligible organizations using Claude's most capable models, human review of whatever that monitoring finds is handled by the customer's own staff in place of Anthropic's reviewers. The flagged cases that those staff members review are called Safety Cases.